**Q: I ran `claude import` and got "Could not read Claude Code config" and it just quit. What config is it talking about?**

It means `~/.claude.json`, the file where Claude Code keeps your account details and per-project state. Claude Code couldn't parse that file, so `claude import` exited with code 1 and printed:

```text
Could not read Claude Code config — run `claude` with no arguments to recover it.
```

The subcommand has to read `~/.claude.json` to check whether import is available. An interactive session shows a recovery dialog for a broken file, but `claude import` doesn't show that dialog, so it stops. Before v2.1.222, the same command with an unreadable file started an interactive session, and its dialog handled the file.